# MCP Inspector CLI and OAuth: questions and answers

**Why did the CLI quit with `auth_required` instead of opening a browser?**
Interactive OAuth needs a TTY on stdin or on stderr, or else `MCP_AUTO_OPEN_ENABLED=true`. With neither, which is how CI normally looks, the CLI fails at once so that it does not wait as long as fifteen minutes for a callback.

**Does logging through `2>&1 | tee` break the interactive login?**
No. That pipes stderr, but stdin is still a TTY, and one of the two is enough.

**How can I see which OAuth step is failing?**
Pass `--oauth-debug`, which both the CLI and `mcpdo connect` accept. It reports on stderr, and `--quiet` does not silence it. You see metadata URLs and their statuses, the request and response for client registration, the authorization URL, and the request and response for tokens. Client secrets, verifiers, codes and tokens appear redacted.

**Can `--use-stored-auth`, the flag that reuses a stored login, lose my refresh token?**
It is unlikely but possible when refresh tokens rotate, meaning that each is single-use. The stored entry has no recorded expiry, so a stored refresh token is exercised on every such run. Two simultaneous invocations on one state file can race for it, and a crash after a successful refresh but before the write-back leaves the rotated token unsaved. Re-authorizing in the web client repairs either case.

**How do I force a clean login from the command line?**
Use `--relogin`, available for HTTP/SSE servers only. It removes the stored OAuth for the server URL ahead of connecting, and it also revokes the grant at the authorization server unless you add `--no-revoke`.